**What does the DCF slash command in Anthropic's financial-services repo do, and what do I pass to it?**

The file `commands/dcf.md`, in the financial-analysis vertical plugin of the GitHub repository anthropics/financial-services, defines a slash command for discounted cash flow (DCF) valuation. Its front matter reads:

```
---
description: Build a DCF valuation model with comps-informed terminal multiples
argument-hint: "[company name or ticker]"
---
```

You give it one argument, a company name or a ticker, and Claude uses that as the company to value. If you run it with nothing after it, the command tells Claude to ask, "What company would you like to value?" "Comps" in the description is short for comparable public companies.